A destination is the setting that turns on delivery of OpenTelemetry spans from the Claude API. It gives the API two pieces of information: the OTLP endpoint of your observability platform, and the way to authenticate with that endpoint. To create a destination, you need credentials for the endpoint, such as an API key for the observability platform.